**Worked example: a museum guide that credits its catalogue entries**

A museum app already runs its own catalogue search before calling Claude, so the matching entries are in hand when the request is built. The goal is Retrieval-Augmented Generation (RAG), meaning answers drawn from retrieved documents, with each claim traced to its entry. Search result content blocks serve this purpose on the Claude API. Claude cites them as it cites web search results, and every citation carries the source and title that the app supplied.

The Messages API takes these blocks by two routes. A custom tool can return them in a tool result, which suits content fetched at runtime. Pre-fetched or cached content can go straight into a user message, and that is the route used here with the Python SDK:

```python
from anthropic.types import TextBlockParam, SearchResultBlockParam

client = Anthropic()

response = client.messages.create(
    model="claude-opus-5-6",
    max_tokens=1024,
    messages=[
        {
            "role": "user",
            "content": [
                SearchResultBlockParam(
                    type="search_result",
                    source="catalogue://object-0417",
                    title="Bronze ship's bell",
                    content=[
                        TextBlockParam(
                            type="text",
                            text="The bell is displayed in Gallery 4 and was donated in 1962.",
                        )
                    ],
                    citations={"enabled": True},
                ),
                TextBlockParam(type="text", text="Where can I see the ship's bell?"),
            ],
        }
    ],
)
```

Catalogue entries have no public web page, and that is no obstacle: `source` accepts any stable string, so the internal identifier `catalogue://object-0417` works as well as a URL.

The `citations={"enabled": True}` argument is necessary because citations start out disabled. If the app sends five entries, all five need matching settings, since one request cannot mix enabled and disabled search results.